**A worker outside a container can leave processes behind**

Suppose your worker for self-hosted Claude Managed Agents runs outside any container or pod, and an agent launched a long-lived script. After you pause the agent, that script can survive even the end of the worker. Inside a container or pod, such background processes last until the session's container or pod ends. Commands in progress get cut off faster with the release's sandbox images, usually immediately or in about 30 seconds when the worker is responsive, while other workers may run them to completion. The remedy for both is stopping the sandbox.